**Q: I'd like every file Claude Code touches to come out formatted. How is that usually done, and how do I know it's working?**

This is the most common hook people set up. A hook is a command that Claude Code runs at a fixed point in its lifecycle, configured in `settings.json`.

Choose the `PostToolUse` event, which runs after a tool call completes, and give it the matcher `"Edit|Write"`. The matcher restricts the hook so that it fires after Claude uses either the Edit tool or the Write tool. For the command, call whichever formatter your project already uses, such as Prettier.

Testing takes one step: ask Claude to edit a file, then open that file and check that it was reformatted.